**Q: After the claim-by-claim findings, how does a review from the claude-for-legal marketing-claims-review skill wrap up? Does it decide what I do next?**

It closes with a next-steps decision tree, following the `## Outputs` section of the product-legal plugin's CLAUDE.md configuration file. There are five default branches:

- draft the X
- escalate
- get more facts
- watch and wait
- something else

The skill calls these "a starting point, not a lock-in," and tells Claude to customize the options to whatever the review just produced. The decision itself stays with counsel. In the skill's words, "The tree is the output; the lawyer picks." Claude's job is to lay out the branches, and the lawyer chooses which one to take.